**Finding out what a Sentry organization contains**

Learning which Sentry organizations a token can see takes one call, and appending an organization's slug returns that organization's details:

```
GET /api/0/organizations/
GET /api/0/organizations/{org}/
```

Four sub-paths of the second URL answer narrower questions. The distinct values of a tag key across the whole organization come from `tags/{key}/values/`, its environments from `environments/`, and the source repos linked for commit/release linking from `repos/`. Projects are listed at `projects/`, which takes `cursor` and `query`. Anthropic's claude-tag-plugins repository groups these calls under Organizations in the reference of its `sentry-api` skill.